**Q: Okay, total beginner here. The Claude Code installer finished without errors and now I'm staring at a prompt. How do I start the thing?**

Go to your project first, then launch it. Getting started with Claude Code, Anthropic's terminal-based agentic coding tool, takes two steps in the README of anthropics/claude-code: install it, then navigate to your project directory and run `claude`. You have done the first step, so change into the folder that holds your code and enter:

```bash
claude
```

From there you use natural language commands to have Claude Code execute routine tasks, explain complex code, or handle git workflows. If something goes wrong, the setup documentation covers troubleshooting.